**Q: I'm an admin at a company with its own model provider. Do the instructions and MCP servers I set in the admin console reach developers who use Claude Code in a terminal?**

They do from Claude Code 2.1.359 (January 5, 2027). That release added an organization's instructions and MCP servers from the admin console to Claude Code in a terminal. It applies to organizations with their own model provider, and that provider must be one that a terminal can use.

Tell your developers about a warning that arrived in the same version. When Claude Code can't see a person's Enterprise Admin Console sign-in, for example because the Keychain is locked, it warns that it is using that person's own login or API key.